**Do real users get the pages your test page showed?**

Matching pages are the sign of success: what you see after adding your Claude connector from its listing should be identical to the run on the connector's test page. For a fair comparison, pick a Free, Pro, Max, or Ultra Claude account that doesn't have the connector and has no account in your product, and open a browser that's logged out of your product. Then choose **Continue with Claude** in Claude's dialog box and finish connecting. This is the test from your listing for the beta feature sign-up from your connector.